Saved plugin archives should be named after the plugin ID and version ID in the request path, because the attachment filename that the server supplies comes from the Plugin's name and is not unique. For example:

```bash
curl https://api.anthropic.com/v1/organizations/plugins/$PLUGIN_ID/versions/$VERSION/content \
    -H 'anthropic-version: 2026-10-21' \
    -H "Authorization: Bearer $ANTHROPIC_API_KEY" \
    -o "$PLUGIN_ID-$VERSION.zip"
```

The body written to disk is the `.zip` archive, delivered as `application/zip`. This advice applies to Download Plugin Version Archive, part of Anthropic's Plugins API for Claude Enterprise organizations.